**Our logs are full of "with on-demand throughput isn't supported" from Bedrock when calling Claude Opus 5. Is on-demand just not possible for this model?**

The problem is the model ID in your request. Amazon Bedrock returns that HTTP 400 when it receives a base model ID without a routing prefix, which fails in most AWS regions. The full message spells out the remedy:

```text
Invocation of model ID anthropic.claude-opus-5 with on-demand throughput isn’t supported. Retry your request with the ID or ARN of an inference profile that contains this model.
```

An inference profile ID is the base ID with a prefix and a period in front. Change `anthropic.claude-opus-5` to `global.anthropic.claude-opus-5`, or pass that profile's full ARN, and send the request again. Claude Opus 5 is also listed with `us`, `eu` and `au`.